**Worked example: three requests in a Phoenix project with the Elixir LS plugin**

A developer has installed the Elixir LS plugin, which connects Claude Code to ElixirLS, a language server that analyzes Elixir code. She begins work on the Elixir files of a Phoenix project. She does not have to switch the plugin on, because once installed it activates automatically when she works with Elixir files. ElixirLS runs in the background from there, and with the plugin enabled Claude Code has real-time compiler diagnostics, code navigation and language-aware analysis available to it.

She uses the three example prompts from the plugin's marketplace listing.

Her first request is "Find all compiler warnings in this Phoenix project." Compiler warnings are the subject of the request, and real-time compiler diagnostics are one of the things ElixirLS supplies to Claude Code.

Next she turns to a single module and types "Refactor this GenServer module." This request asks Claude to change existing code. The listing says the background server gives Claude deeper insight into code structure, types and potential issues.

Her last request asks for an explanation with no edit: "Explain what this Ecto changeset pipeline does."

The listing names three benefits of having the plugin enabled: a richer understanding of Elixir and Phoenix codebases, better detection of errors and more accurate code suggestions. It attributes them to the diagnostics, navigation and analysis that come from ElixirLS.